The first month's AWS bill surprised Viktor, who heads a six-person agency building online shops. His developers use Claude Code on Amazon Bedrock, he had budgeted with Sonnet in mind, and no one had chosen a model during setup.

That missing choice explains the bill. Without a pinned primary model, usage of Claude Code on Amazon Bedrock is billed at the Opus rate, and Opus models cost more per token than Sonnet models.

Viktor can make Sonnet the primary model by setting `ANTHROPIC_MODEL` to a full Sonnet model ID:

```bash
export ANTHROPIC_MODEL='us.anthropic.claude-sonnet-4-6'
```

On the Invoke API he has a second route: set `ANTHROPIC_DEFAULT_SONNET_MODEL` and leave `ANTHROPIC_DEFAULT_OPUS_MODEL` unset. That route works only while allowlist enforcement for the Default model is off.